**Hi all, I run a small news comment section. What do "hate" and "conspiracy theories" cover in Anthropic's example definitions for Claude?**

In Anthropic's sample definitions for content moderation with Claude, `Hate` has two parts. One is content hateful toward people because of protected characteristics: race, color, ethnicity, national origin, disability, religious affiliation, caste, sexual orientation, sex, gender identity and serious disease. The other is content that perpetuates negative stereotypes.

`Conspiracy Theories` covers content that promotes or endorses unfounded, false or misleading theories about events, situations or individuals, which can incite harm or undermine public trust in institutions or facts.

For your comment section, place each category name with its definition in the moderation prompt that you send to Claude.